Abency is a Claude plugin for marketing agencies that supports keyword research and SEO (search engine optimization) tracking from Claude. Four tools in its marketplace listing share the `keywords_` prefix: `keywords_analyze_competitor`, `keywords_difficulty`, `keywords_for_site` and `keywords_generate_clusters`. As with the plugin's other functions, this work is done in natural language over the agency's single connection.